A bootcamp graduate on his first JavaScript job opens an empty file and does not know which package path gives him Zoom's chat client, or where to put the setup code that needs `await`. The Rivet getting-started pattern in the Zoom plugin of Anthropic's knowledge-work-plugins repository answers both. It imports the Team Chat client from the `teamchat` path of the Zoom Rivet package and builds it with `new TeamChatClient({...})` inside an async function that is invoked immediately:

```javascript
import { TeamChatClient } from "@zoom/rivet/teamchat";

(async () => {
  const teamchatClient = new TeamChatClient({
    clientId: process.env.RIVET_CLIENT_ID,
    clientSecret: process.env.RIVET_CLIENT_SECRET,
    webhooksSecretToken: process.env.RIVET_WEBHOOK_SECRET_TOKEN,
    installerOptions: {
      redirectUri: process.env.RIVET_REDIRECT_URI,
      stateStore: process.env.RIVET_STATE_STORE_SECRET,
    },
    port: Number(process.env.RIVET_PORT || 8080),
  });

  const server = await teamchatClient.start();
})();
```

Because the wrapper is async, the later call `await teamchatClient.start()` can sit inside it.